More than half the cost of running Claude Fable 5.2 alone could be removed on Anthropic's internal defect-search benchmark (Claude Managed Agents, pre-release runs), but not for free. Savings of 54%, 56% and 71% relative to the model alone at `low`, `medium` and `high` effort came with mean F1 lower by 3.2, 4.3 and 7.5 points. The configuration making that trade kept Claude Fable 5.2 as orchestrator at `high` and handed each corpus part to a Claude Sonnet 5.5 subagent.